# Which Plugin Marketplaces Endpoint to Call: A Decision Guide for the Claude API

Plugins live in plugin marketplaces, and the beta organization part of the Claude API reference gives five operations for them under `/v1/organizations/plugin_marketplaces`: list, get, update, validate a repository, and validate an archive. What you already have in hand usually decides which one to call. Three common starting points follow.

**You have a marketplace ID and want that marketplace.** Call Get Plugin Marketplace, putting the ID in place of `{marketplace_id}`. It retrieves that one marketplace.

```
GET /v1/organizations/plugin_marketplaces/{marketplace_id}
```

**Your marketplace is in a public GitHub repository, and you want to know whether it would synchronize into claude.ai.** Validate Plugin Marketplace Repository is the endpoint for this case. It runs the check without connecting the marketplace and without storing it.

```
POST /v1/organizations/plugin_marketplaces/validate_repository
```

**Your marketplace is a directory that you can upload.** Package the marketplace directory as a `.zip` and send it to Validate Plugin Marketplace Archive. The question answered is the same, whether the marketplace would synchronize into claude.ai, and the uploaded marketplace is likewise neither connected nor stored.

```
POST /v1/organizations/plugin_marketplaces/validate_archive
```

Between the two validation calls, the choice rests on the form of the input, which is either a public GitHub repository or a zipped directory. If none of these three situations matches, the remaining two operations are listing marketplaces and updating a marketplace.